An MCP (Model Context Protocol) client author in early 2026 could not detect a missing resource by checking for one error code. The specification recommended `-32002`, yet half of the SDKs, 5 out of 10, did not return it, so a check for that value alone missed servers built on the others. This 5-of-10 count describes the SDKs as they stood when SEP-2164, "Standardize Resource Not Found Error Code", was written; the proposal was created on 2026-01-28 and cited the figure in its backward compatibility analysis.